A skill is a markdown file containing natural language instructions and files that Claude can reference when needed. Anthropic's data team, writing in August 2026 about its Claude Tag analytics agent in Slack, described a skill as the way to teach Claude how to do a task aligned with a team's style and requirements. In that deployment, skill files encode the team's analytical conventions.